**Is there a session ID or flag that carries Claude's reasoning into the next user question?**

You don't need one. With adaptive thinking on the Claude API, the reasoning travels in the `messages` list, provided you append each response whole. Keep one shared list and run the same loop again. In this Python SDK sketch, `send()` calls `client.messages.create` on `claude-opus-5-6` with that list:

```python
messages = []

def ask(question):
    messages.append({"role": "user", "content": question})
    while True:
        response = send()
        messages.append({"role": "assistant", "content": response.content})
        if response.stop_reason != "tool_use":
            break
        ...  # run the tools, append the tool_result blocks

ask("Will product MUG-7 sell out before a reorder lands?")
ask("How about MUG-9? Can both share one order?")
```

The second call starts with the first turn's thinking blocks already in the history, so no other code changes.